**Q: I requested variants across a big stretch of genome from Claude Science. The file is around 25 MB and opens as raw text rather than a genome track. How do I get the viewer?**

File size is the thing to address. When a Claude Science result in Claude opens as text and its file is over 10 MB, ask Claude for a smaller file. For genome data, a practical way to shrink it is to request just one region of the genome.

Once Claude sends the smaller file, select it in the answer on a computer. Genome track files such as `.vcf`, `.bed`, `.gff3`, and `.gtf` let you jump to a position and zoom in on variants, genes, or regions.